"My staff aren't against it. They just freeze when I ask them to try it," says the owner of a landscaping company, who wonders whether other owners face the same thing.

Anthropic's survey data suggests many do. Before launching Claude for Small Business, a Claude Cowork plugin that connects Claude to the tools owners already use, Anthropic surveyed small business owners. Of those surveyed, 81% said they were open to new AI tools. Their top pain point was employees being unsure how or when to use those tools. Lina Ochman, Anthropic's Head of U.S. SMB, reported both results in September 2026 and described the gap as one of AI fluency, meaning the ability to understand and use AI well. Anthropic has released a course on the subject, AI Fluency for Small Businesses, which it created with PayPal.